After a spreadsheet-analysis assistant gains a charting tool mid-session, its backend resends the saved history, reasoning blocks included, and receives a 400 error saying "bound to a different conversation".

The assistant uses message threads, a Claude API beta (header `message-threads-2026-08-12`). Because `tools` and `system` are create-only fields, changing them correctly requires a new thread started with the full conversation. On a model with preserved thinking, that change invalidates the conversation's existing `thinking` and `redacted_thinking` blocks, and sending them can return this error.

The backend should strip both block types from the history before the new create request. They must also stay out of any later replay, meaning the full resend that follows a `thread_not_found` 404 error, so removing them from the stored copy is the simplest approach. There is a cost: the model then answers without that earlier reasoning.